**Get Connector Request: accepted credentials**

The Get Connector Request endpoint of the Claude API (`GET /v1/organizations/connector_requests/{directory_connector_id}`) takes two kinds of key. The first is an Admin API key holding either the `read:connectors` scope or the `read:org_audit` scope. The second is a Compliance Access Key holding the `read:compliance_org_data` scope, and that scope is accepted only while the Compliance API is enabled. The endpoint reads member requests for one directory connector and is part of the beta Connectors API, available to Claude Enterprise organizations only.